**Q: I thought the lost-in-the-middle problem only applied to big pasted files. My issue is a very long chat with Claude where details from partway through seem to slip. Should I add more background to fix it?**

The problem isn't limited to files. For large language models, loss of information in the middle of the context happens in long conversations, in pasted documents, and in any context window filled to the brim. Adding background is not the fix, because each new piece pushes other pieces further into the middle, where they get less weight. Smarter structure is the remedy: put your most important instructions at the beginning and end, restate a must-follow constraint near the end, and leave out what isn't needed.